The opaque placeholder of an `environment_variable` vault credential in Claude Managed Agents (beta) stands in for the real secret inside the sandbox. When it appears in a location that `injection_location` has disabled, it is neither substituted nor stripped, and the request goes to the third party with the literal placeholder string in that spot. A placeholder reaching the service signals one of two causes: the location is disabled for the credential, or the credential's `networking.allowed_hosts` does not cover the destination host.